**Someone disabled our default workspace's KMS key, and every Anthropic organization webhook went quiet, storage events included. Are those connected?**

They can be. If your default workspace's encryption key fails, and that key encrypts an endpoint's name, description or signing secret, you might miss every event until the key works again. That covers `external_storage.failed` and `external_storage.recovered`, and even the key's own `external_key.failed`.

Bucket status remains trustworthy during the gap. `status.healthy` on a customer-owned storage bucket stays up to date, so read it directly with an Admin API key or an `org:admin` token:

```http
GET /v1/organizations/external_storage/{external_storage_id}
anthropic-beta: efs-2026-10-01
```

The value reflects the latest daily check that reached a result, not a live test. Organization webhooks are in beta on the Claude API.